**`mount_path` in Add Session Resource**

`mount_path` is an optional body parameter of the Claude API's beta Add Session Resource endpoint, `POST /v1/sessions/{session_id}/resources`. It sets the path at which the file is mounted in the container of the Managed Agents session. The parameter accepts a string of 1 to 4096 characters, or null. Its default is `/mnt/session/uploads/<file_id>`, where `<file_id>` is the ID of the uploaded file. This body chooses a custom path:

```json
{
  "file_id": "file_011CNha8iCJcU1wXNR6q4V8w",
  "type": "file",
  "mount_path": "/uploads/receipt.pdf"
}
```